**Q: Does the job-post-builder skill lock you into a fixed list of skills to grade? I believe every role has to use the same set.**

That belief is mistaken. The interview guide reference in the job-post-builder skill of Anthropic's small-business plugin presents its list as typical competency areas to cover, and it tells you to adapt them to the role. There are six:

- Communication & stakeholder management
- Problem-solving & analytical thinking
- Ownership & accountability
- Collaboration & influence
- Domain/technical skills
- Adaptability & learning

Each competency you use gets its own questions in the guide's Competency Question Bank and its own descriptions of a 1, 3 and 5 in the Scoring Rubric.